Sam is teaching himself Claude Code from bookmarked blog posts and forum threads, and the words he learns there differ from the ones in the current docs. Several terms were renamed; the old ones linger in older docs, blog posts and community content. When searching the Claude Code docs, he should use the current names:

| Older term | Current name |
| - | - |
| Headless mode | Non-interactive mode |
| Web session | Cloud session |
| Custom commands | Skills |
| Slash commands | Commands |
| Routines | Cloud scheduled tasks |
| Extra usage | Usage credits |
| `Task` tool that started subagents | Agent tool |

"Claude Code on the web" once meant any cloud session and now names only the browser surface at claude.ai/code. Much of the older syntax in his bookmarks remains usable: the `-p` flag behaves the same, `.claude/commands/` files and `Task(...)` still work, and `/routines` is an alias for `/schedule`.